# Where the TypeScript Agent SDK looks for a session to rename, tag or fork

Without any location hint, a rename, tag or fork in the TypeScript Agent SDK (`@anthropic-ai/claude-agent-sdk`) looks through every project directory to find the session UUID. A caller who knows which project the session belongs to can name that project's directory path instead. The field that carries the path is `options.dir`, which defaults to `undefined` and is shared by `forkSession()`, `tagSession()` and `renameSession()`.

```typescript
import { forkSession, tagSession } from "@anthropic-ai/claude-agent-sdk";

// sessionId is the UUID of an existing session
await tagSession(sessionId, "archive");                     // all project directories
await forkSession(sessionId, { dir: "/path/to/project" });  // names the project
```